**How to get Claude to suggest a suitable analytical approach**

If you would like Claude to propose appropriate ways of tackling a financial analysis, tell it where the work is heading. A request about Tesla, Ford and GM that says the purpose is to compare operational efficiency gives Claude an objective against which to choose a method. Put that objective at the beginning instead of revealing it later: state your end goal upfront.